**We run several self-hosted Claude Managed Agents servers and plan to set `store.model_request_retention_days` to `0`. What order do we do things in, and can we undo it?**

Follow this order:

1. Upgrade every server to the latest release, because an earlier release fails to start with this setting.
2. Set `store.model_request_retention_days` to `0`.
3. Restart your servers.

The value `0` stops the records that the server keeps of each model reply and deletes the existing ones from your database, usually within 2 hours of the last restart. That deletion is permanent. Database backups keep their copies, though. Without the records, the server can't find the session behind a given model reply.